**A required string argument in a Claude tool**

A weather lookup needs to know which place to check, so a tool definition for Claude marks that argument as mandatory. In JSON Schema terms, the arguments form an object, the place is a string property, and its name appears in the required list:

```python
"required": ["location"]
```

This is the design of the example `get_weather` tool, whose `input_schema` (the section that describes the function's arguments) is an object with a required string property called "location".